**Code review: request settings for a Claude Fable 5.2 research agent**

A pull request points a research agent at Claude Fable 5.2 on the Claude API. Its description lists these settings and behaviors:

| Item | Proposed in the pull request |
| :-- | :-- |
| Model ID | `claude-fable-5-2` |
| `tool_choice` type | `any` on the first step, `tool` on the last step |
| Sampling | A shared helper sets `temperature`, `top_p` and `top_k` |
| History | Earlier turns are rewritten before each request |

**Comment on `tool_choice`.** Both steps will fail. The types `any` and `tool` force a tool call, and forced tool use returns a 400 error on Claude Fable 5.2. Switching from one of these types to the other does not help, so please remove both.

**Comment on sampling.** Please change the helper so that it leaves out `temperature`, `top_p` and `top_k` for this model. Requests to Claude Fable 5.2 should omit all three, since certain values produce a 400 error.

**Comment on history.** The rewrite step conflicts with preserved thinking. Claude Fable 5.2 always uses adaptive thinking, where the model chooses how much to think, and that mode can't be turned off. Thinking blocks are the parts of the conversation that carry this thinking. Under preserved thinking, an edit to earlier turns invalidates them. As written, the agent makes such edits before every request. Please reconsider whether the rewrite is needed.

**Verdict.** Changes are requested on three rows. The model ID is correct for the Claude API.